**Pull request description: receipt scanner, Claude Opus 4.5 to `claude-opus-5-6`**

*Summary.* The scanner sends receipt photos through the Messages API and calls tools to file each expense. This pull request covers four migration checklist items. Other changes from Claude Opus 4.5, such as removing prefill and sampling parameters, are in separate pull requests.

*1. Token limits and estimates.* Claude Opus 5.6 costs less per token than Claude Opus 4.5, but the same text can take more tokens. The limits and the cost estimates now allow for higher counts. This item applies to moves from Claude Opus 4.6, 4.5 and 4.1. For the same three models, applications that send images should recheck both costs and coordinates, so both were rechecked on sample receipts.

*2. Status messages.* The old code forced the model to produce status messages while it worked. Progress updates replace them, as the checklist asks for code written for Claude Opus 4.6, 4.5 or 4.1.

*3. Tool input.* The code that reads tool input was checked. Only two starting models carry this step, Claude Opus 4.5 and Claude Opus 4.1, so reviewers who migrated from a later model may not have seen it.

*4. Prompts.* The prompts were reviewed against Anthropic's "Prompting Claude Opus 5.6" page, which covers what to change. A prompt review belongs to every migration to Claude Opus 5.6.

*Note for reviewers.* Changes to `system` or `tools` should be applied in new conversations. Applying them to a running conversation might require dropping the failing blocks.